**First time letting an agent modify our production Claude prompt against an eval, and I'm nervous. Which `/claude-api hillclimb` mode gives me a say on each change?**

Choose "one round at a time". In that mode the loop proposes a change, runs the eval, reports the result and asks you again, so you steer every step. "Until plateau" is the recommended mode, but it keeps going autonomously until gains flatten or another tracked metric regresses outside noise, which means you would hear back only after it stops.

There is also a middle option, "N rounds". You type a number, the loop runs that many rounds autonomously, reports, and asks whether to continue. It gives you periodic check-ins, though not control over each individual change.